Claude Code's Code Review can read just the root `REVIEW.md` of a repository, the file of review instructions, and leave the subdirectory copies unread. If instructions from a subdirectory `REVIEW.md` seem to have had no effect on a GitHub pull request, look at the **Claude Code Review** check run. The root-only case is the one where it says: "This review applied the repository's review instructions (REVIEW.md) from its default branch, which is not protected against direct pushes."